**What to request before setup day**

A developer at a tutoring startup has one afternoon to connect Claude to the company's homework-feedback app. Past cloud setups stalled halfway while she waited for someone to grant her rights, so she wants to file a single access request beforehand.

For Claude Models on Google Cloud (Anthropic managed), the Claude API run by Anthropic and reached through a Google Cloud project, her request should cover three things:

- Permission to purchase in Google Cloud Marketplace on the billing account.
- Permission to enable services on the project.
- An IAM role that lets her open the Claude Console.

The IAM role is needed for the fourth setup step, where she opens the Claude Console. Three predefined roles exist: `roles/claude.viewer`, `roles/claude.user` and `roles/claude.admin`. Only `roles/claude.admin` on the project opens the Console, so that is the predefined role to ask for.